`workforce-management.md`, the Zoom plugin's reference for the Zoom Workforce Management API in Anthropic's `knowledge-work-plugins` repository, describes its own purpose as endpoint discovery and inventory. It distinguishes itself from the `examples/` folder of the same `rest-api` skill, which it refers to by the relative path `../examples/`. In its words: "Use `../examples/` for orchestration patterns, not as the canonical source of path names."